How does a marina's berth-booking agent learn what the harbor's own Ruby lookup found? The developer has the answer in a variable and is unsure which identifier ties it to the agent's request.

Claude Managed Agents takes the output of a custom tool (one run by the developer's code) as a `user.custom_tool_result` event. Its `custom_tool_use_id` is the id of the `agent.custom_tool_use` event that asked for the tool, an `sevt_...` value, and `content` is a list of blocks. In the Anthropic Ruby SDK:

```ruby
client.beta.sessions.events.send_(
  session.id,
  events: [{
    type: "user.custom_tool_result",
    custom_tool_use_id: "sevt_abc123", # the agent.custom_tool_use event's id
    content: [{type: "text", text: "Berths 4 and 9 are free on Saturday."}]
  }]
)
```

This applies to permitted calls only, so `evaluated_permission` is checked first. An `ask` call is confirmed before the lookup runs, and a `deny` call is neither run nor answered.